Marta's snapshot test fails after she saves an agent conversation to Postgres and reads it back: the values match, but the object keys come out in a different order. Nothing is corrupted. The reference `PostgresSessionStore` for the Claude Agent SDK for TypeScript, an example adapter that isn't maintained as production code, stores each transcript entry in a `jsonb` column, and `jsonb` reorders object keys on read-back.

The `SessionStore` contract, which defines how an adapter must behave, explicitly allows this. Its `load()` method has to return entries that are deep-equal to what was written, not byte-equal, and the SDK never byte-compares entries. Marta's simplest fix is to compare parsed objects in her test. If she does need byte-stable storage, she switches the `entry` column of `claude_session_entries` to `json`, which preserves the text as-is, or to `text`.